A scope-limiting prompt keeps Claude Fable 5 from tidying or refactoring code unasked at higher effort, the setting that trades intelligence against latency and cost. Its core wording is:

```text
Don't add features, refactor, or introduce abstractions beyond what the task requires.
```

It goes on to say "do the simplest thing that works well." The prompt can also forbid error handling for scenarios that cannot happen, confine validation to system boundaries (user input, external APIs), and exclude feature flags or backwards-compatibility shims when the code can just be changed.